A knitting-pattern converter on the Claude API recently began caching its long stitch glossary. Its maker wants proof that caching eased the pressure, and wonders whether the lengthy converted patterns are now the tighter constraint.

Two charts on the Claude Console Usage page answer this for a given rate limit, such as one model's.

**Rate Limit - Input Tokens** plots three metrics:
- the hourly maximum of uncached input tokens per minute
- the current input tokens per minute rate limit
- the cache rate, meaning the percentage of input tokens read from the cache

**Rate Limit - Output Tokens** plots two:
- the hourly maximum output tokens per minute
- the current output tokens per minute rate limit

The cache rate shows how much input comes from the cache, and it appears only on the input chart. Comparing each hourly maximum with its limit shows which side has less room.